**Q: In my Linux Meeting SDK code I plan to join the Zoom meeting first and hook up event handlers once I'm in. That's the normal sequence, isn't it?**

It isn't the order given by the Meeting SDK Linux preflight runbook in the Zoom plugin for Claude, found in Anthropic's knowledge-work-plugins repository. Event handlers get registered at the very start, together with initialization. The lifecycle order it asks you to confirm is:

1. Initialize the SDK and register event handlers.
2. Authenticate the SDK session/token.
3. Join or start the meeting or webinar with role-appropriate credentials.
4. Handle in-meeting events and network/media state updates.

Joining is therefore the third step, coming after both handler registration and authentication.